**Error codes of Cancel a Message Batch**

The beta Cancel a Message Batch endpoint of the Claude API (`POST /v1/messages/batches/{message_batch_id}/cancel`) lists two error codes:

- `claude_code_key_creator_not_member`, HTTP status 400
- `organization_on_hold`, HTTP status 400

Each code appears in the response body as the value of `error.details.error_code`. These come in addition to the general HTTP errors, which any method of the Claude API can also return.